**Notion and Claude in three stages: answering questions, meeting demand, setting a goal**

Anthropic's case study on Notion, the collaborative AI workspace, traces how the company's use of Claude moved from finding information to doing work.

**Stage one: an assistant for everyday knowledge.** Claude powers Notion features such as AI Writer, Autofill and Enterprise Search, which answers questions from a workspace's knowledge base and connected apps. Notion's AI assistant turned out to be especially valuable for onboarding. Simon Last, the Notion co-founder who leads its AI efforts, reported that a person who has just joined a company uses it 10-20 times daily. He added that Notion gets consistent feedback calling it "amazingly useful for the first few weeks."

**Stage two: customers ask for agents inside Notion.** After a demo of agents working on a kanban board went viral, customers started rigging together webhooks and custom servers to run Claude inside Notion. Product Manager Eric Liu described what the company observed: "We saw that customers were willing to jump through hoops to have a native experience of agents within Notion, and Claude was the one people wanted most." Notion integrated Claude Managed Agents, Anthropic's APIs for cloud-hosted agents, to offer that experience natively.

**Stage three: the stated aim.** Looking ahead, Liu summed up what Notion hopes to become: "We want to be the place where people and agents meet to do work."